**Does the self-hosted Agent Proxy see inside Claude Code's model calls, or only tunnel them?**

It depends on the session's tokens. The proxy decrypts connections to the Anthropic API, and the decrypted traffic includes model calls, claude.ai connector calls, and the session's transcript. It can forward those requests without a separate check, the request description it normally sends Anthropic first. On some API routes, model calls among them, it redeems the token the runner or session sends for the Anthropic token.

Handling differs for a session whose tokens also work without the proxy, such as one on a runner that registers directly. There the proxy checks each API connection and can then pass that connection through without decrypting it.